**Q: I'm new to MCP events. How can I see which kinds of events my server offers, and why might one be missing?**

Run `events/list` in `mcpdo`, the MCP Inspector's experimental connection client:

```bash
mcpdo @my-server events/list
```

It lists the server's event types and goes through every page, so you don't fetch pages yourself. If a type you expected is absent, look under `excluded` in the output. That is where `mcpdo` reports any type it left out because of an invalid `x-mcp-header` annotation.

The command depends on the Events extension (`io.modelcontextprotocol/events`), defined only for the 2026-07-28 protocol and later. Connect with `--era modern` to a server that advertises it; otherwise the command fails with `events_unsupported`.